If Claude Code rejects every channel plugin that a developer passes to `--channels`, the organization's managed settings may hold an unreadable value for `allowedChannelPlugins`. Starting with v2.1.267, such a value counts as an allowlist with no members, and it stays that way until an administrator corrects it. One malformed entry is simply removed, leaving the valid entries in force. Older versions of Claude Code lack this fallback: they discard the key entirely if either the value or a single entry is invalid.